**What sets the limit on an app's actions in a service connected to Claude**

The access that you allow when connecting a service to Claude also determines how much that service's app can do from inside a conversation. If a task tracker's project board appears in Claude and you check off a task, the action takes place within the access you granted at that earlier step. Because such changes can take effect right away and without an approval prompt, treat the app's buttons as you would on the service's own site. Claude applies this limit to the app of every interactive connector.